**Q: What does the Python skeleton look like for a loop that keeps handling Claude's tool requests until it answers?**

A common shape is a `run_conversation(messages)` function:

```python
def run_conversation(messages):
    while True:
        response = chat(messages)

        add_assistant_message(messages, response)

        # Pseudo code
        if response isn't asking for a tool:
            break

        tool_result_blocks = run_tools(response)
        add_user_message(messages, tool_result_blocks)
        
    return messages
```

The `if` line is pseudocode that you replace with a real check. The other names are your own helpers: `chat` sends the history to Claude and returns the full message, `run_tools` executes the requested tools and produces tool result blocks, and the two `add_` functions append to the history. Each pass records Claude's response first, then either breaks or runs the tools and goes around again. Once the loop ends, `messages` is returned.